Nikhil Ndlovu, a security lead, wants an automated reviewer to look for problems particular to his company's internal framework and to stop flagging a pattern his team already considers safe. The claude-code-security-review GitHub Action accepts two optional inputs for this, each the path to a text file and each without a default.

`custom-security-scan-instructions` points to instructions that are appended to the audit prompt, the prompt that drives the scan. `false-positive-filtering-instructions` points to custom instructions for the stage that filters out false positives. Nikhil writes both files, commits them, and references them:

```yaml
- uses: anthropics/claude-code-security-review@main
  with:
    claude-api-key: ${{ secrets.CLAUDE_API_KEY }}
    custom-security-scan-instructions: .github/scan-rules.txt
    false-positive-filtering-instructions: .github/fp-rules.txt
```

The file names here are his own choice.